**Side by side: two betas and the edits that depend on them**

Preserved thinking on the Claude API (Claude Fable 5.2, Claude Mythos 5.2, Claude Fable 5.1, Claude Mythos 5.1, Opus 5.5+, Sonnet 5.5+, Claude Haiku 5.5) rewards append-only transcripts, in which nothing already sent is changed. An edit to `system`, `tools` or earlier messages invalidates the `thinking` blocks after it. Four shapes of edit gain a natural append-only form only through a beta.

| Shape | Beta that provides the form | Without the beta |
|---|---|---|
| Keep-tail compaction (recent turns stay verbatim) | `compact-2026-09-04` | measure the cost, choose a setting |
| Background compaction | `compact-2026-09-04` | measure the cost, choose a setting |
| Tool definition changed under the same name | `inline-tools-2026-09-15` | measure the cost, choose a setting |
| Connector that re-lists its tools | `inline-tools-2026-09-15` | measure the cost, choose a setting |

Both are betas, so confirm availability for your platform and model before planning around them. For the tool shapes, a rename-and-withdraw workaround exists outside the beta, although it is rarely worth the effort.

The setting in the last column is `prefix_mismatch_behavior`. With `"error"`, a mismatch fails loudly, which is the right signal when a mismatch can only come from a bug. With `"drop_block"`, the request is served and the reasoning after the edit is lost. One rule limits the choice: production never runs `"error"` while a measured cause of mismatches remains unfixed. A product that keeps producing mismatches through background compaction or a re-listing connector falls under that rule until the cause is gone.